A backend developer opens a folder of test scripts and wonders which file is in charge, and whether she must generate some starter setup before running anything.

In the classification evaluation of Anthropic's claude-cookbooks repository, the file in charge is `promptfooconfig.yaml`. It orchestrates the evaluation, which runs on the Promptfoo tool, and it defines five sections:

- prompts, the text sent to the model
- providers, the LLMs that Promptfoo connects to
- tests, the checks applied to responses
- a transform, which extracts the output to be tested
- output, the path for the output file

She can skip the setup step. Running `npx promptfoo@latest init` is not needed for this example, because an initialized `promptfooconfig.yaml` already sits in the `evaluation` directory. Reading that file shows her how the whole run is arranged.